**Q: What do I get back when Claude asks the Projects tool for an overview of a project? I'd like to show the instructions, the documents and the knowledge size. I'm on the TypeScript Agent SDK.**

That's the `project_info` variant of `ProjectsOutput`, the output type of the `Projects` tool in the TypeScript Agent SDK. It always includes the project's `name`, `description` and `instructions` as strings, plus a `docs` list in which each entry has a `path` and a `created_at` value that can be `null`.

For size, read the `knowledge` object, which holds two numbers:

```typescript
knowledge: {
  knowledge_size: number;
  max_knowledge_size: number;
};
```

Two further arrays, `files` and `sync_sources`, are optional, so check that they exist before iterating. The result's `method` field equals `"project_info"`, which lets TypeScript narrow the union to this shape.